The "launch your agent in ~60 min" skill rests on a written inventory of what Claude Managed Agents offers, and that inventory gives way to the live public docs whenever the two disagree. Its content came from reading all of the Managed Agents documentation on 2026-06-14, followed by a refresh on 2026-09-21 that checked it against the live docs and public release notes. The document is `cma-primitives.md`, kept in the anthropics/launch-your-agent repository that Anthropic publishes on GitHub.